The `build-mcp-app` skill's abuse-protection reference, in Anthropic's `mcp-server-dev` plugin, gives a tiered token-bucket rate limiter in TypeScript for authless MCP servers. Each bucket holds tokens up to a capacity and refills at a set rate per second.

```ts
const ANTHROPIC_CIDRS = ["160.79.104.0/21", "153.61.216.0/21", "2607:6bc0::/48"];
const TIERS = {
  anthropic: { capacity: 600, refillPerSec: 100 }, // shared pool
  other:     { capacity: 30,  refillPerSec: 2   }, // per-IP
};
```

`ANTHROPIC_CIDRS` lists Anthropic's egress IP ranges. The `anthropic` tier is one shared pool, and the `other` tier applies per IP address.